The reorder assistant at a plant nursery is already defined in Terraform, but a shell script still sets up everything around it: the place it runs, a supplier login, a weekly schedule and a packaged set of instructions. The developer would like to retire the script.

For Claude Managed Agents, the Anthropic Terraform provider (beta) has types for these pieces as well as for agents and memory:

- `anthropic_beta_environment` for environments
- `anthropic_beta_vault` and `anthropic_beta_vault_credential` for vaults and their credentials
- `anthropic_beta_deployment` for deployments
- `anthropic_skill` for skills

One job stays outside Terraform. The provider does not create sessions: the application starts them, or a deployment starts them on its schedule. The nursery's weekly run therefore fits a deployment, while sessions started on demand come from application code using IDs that the configuration outputs. Arguments for each type are on its Terraform Registry page.